**"I couldn't find a Claude Code environment for your account"**

This reply from Claude Tag in Slack means that Claude couldn't resolve an environment for a one-to-one DM. Such DMs run on your account rather than on the organization's. The first step is to mention Claude again. If the message keeps appearing, move on to Claude Tag's troubleshooting guidance for environment errors in a DM.